**Separating API and subscription usage of Claude Code**

A dashboard built on the Claude API's Claude Code Usage Report (`GET /v1/organizations/usage_report/claude_code`, beta) can split records by kind of account. API customers are labeled `"api"` and Pro/Team customers are labeled `"subscription"`; that label is the `customer_type` field. A second value narrows subscription customers to a tier, `"enterprise"` or `"team"`, and is `null` when the record belongs to an API customer. That tier is held in the optional field `subscription_type`.